**How do I turn on the Analytics API and get a key?**

You need to be the Primary Owner of your Claude Enterprise organization, because that is the only role able to enable the Analytics API or create its keys. The API gives programmatic access to the usage and engagement metrics in the analytics dashboard. As Primary Owner:

1. Go to Organization settings > API.
2. Under APIs, turn on Analytics API.
3. Under Keys, click "+Create key".
4. Select the `read:analytics` scope.

Owners and Admins can't perform these steps, so if you hold one of those roles, ask your Primary Owner to enable the API and create the key.